**Finished the Docker Compose install of our MCP tunnel. Any cleanup left?**

Everything works from Claude Enterprise now. I've got two tokens sitting in my notes and I'm not sure both are still needed.

**Answer:** Revoke the setup token. An MCP tunnel uses two kinds of token: a connect token, which authenticates the tunnel client's outbound connection, and a setup token, which should be revoked after setup. That applies to Helm installs as well as Docker Compose, and each has its own revocation steps.

The reason is what the pair allows. An attacker who holds both a connect token and a setup token can add their own certificate authority (CA) to your tunnel, run a proxy that Anthropic trusts, and read your requests, including OAuth tokens.